**Troubleshooting: missing OpenTelemetry spans for Claude requests in Python**

Tracing for the Anthropic Python SDK and the Claude API is in beta as of October 13, 2026. A span is one timed step in a trace.

**No spans appear at all.** Check the installed packages first. The `anthropic` package brings in only `opentelemetry-api`, which defines the interface and records nothing, so `opentelemetry-sdk` and an exporter must be installed next to it. On Python 3.11+:

```
pip install -qU "anthropic>=1.14.0" opentelemetry-sdk opentelemetry-exporter-otlp-proto-http python-dotenv
```

**Early requests are untraced, later ones are traced.** Look at the startup order. The SDK emits into the global tracer provider, the object that creates spans, so `trace.set_tracer_provider()` has to run before the first call you want traced. No tracing argument on `anthropic.Anthropic()` is needed.

**SDK spans arrive, but the API's server-side spans do not.** Your exporter cannot carry them, since API spans never enter your process. They go directly from Anthropic to your backend through a destination, which is the backend's OTLP (OpenTelemetry Protocol) HTTPS endpoint and auth header. Someone with the admin role in your Anthropic organization registers it once in the Console.

**The requests run on Amazon Bedrock, Google Vertex AI or Microsoft Foundry.** Missing server-side spans are expected there. Those platforms have SDK spans, while API spans come from the Claude API only.

**You cannot tell where API spans should sit.** Search beneath the SDK's span for the request. The SDK sends a `traceparent` header with every request, and the Claude API uses it to attach its span as a child of the SDK's span. Both then share one trace with your handler and database spans.